The `requires_action` stop reason on a `session.status_idle` event means that a tool call is waiting on the client and the turn isn't over. An async tools client for Claude Managed Agents (beta) therefore keeps reading the stream. It leaves the loop when `session.status_idle` has any other stop reason, or when `session.status_terminated` arrives. The Python client reads the reason from `event.stop_reason.type`:

```python
for event in stream:
    match event.type:
        case "session.status_idle":
            if event.stop_reason.type != "requires_action":
                print(f"Session idle: {event.stop_reason.type}")
                break
        case "session.status_terminated":
            break
```